**Standardizing Instrument Output with the instrument-data-to-allotrope Skill**

Laboratory instruments export results as PDF, CSV, Excel or TXT files. The instrument-data-to-allotrope skill, which ships in the bio-research plugin of Anthropic's GitHub repository anthropics/knowledge-work-plugins, turns such files into Allotrope Simple Model (ASM) JSON or into a flattened two-dimensional CSV. It can detect the instrument type automatically.

The intended users are scientists who need instrument data in a standard shape for a laboratory information management system (LIMS), a data lake or downstream analysis. Typical requests that trigger the skill are converting instrument files, standardizing lab data, preparing data for upload to a LIMS or electronic lab notebook (ELN), and generating parser code for production pipelines.

A conversion runs in four stages. The instrument type is first identified from the file contents, either by auto-detection or because the user names it. Parsing follows, using the allotropy library natively or a flexible fallback parser. The third stage produces three artifacts: ASM JSON, flattened CSV, and Python parser code for handoff to a data engineer. Finally the files are delivered together with a summary and usage instructions.

One structural rule governs the ASM output: direct instrument readings belong in `measurement-document`, while values derived from them belong in `calculated-data-aggregate-document`. Deciding where a field goes is not always obvious. A column might be raw or calculated, or might describe a device setting or an environmental condition. For these cases the skill instructs Claude to consult `references/field_classification_guide.md` and, when the ambiguity remains, to confirm the mapping with the user instead of guessing.